**Runbook: leaving a Managed Agents workflow job unattended overnight (Python SDK, beta)**

This checklist is for a client that drives a Claude Managed Agents session whose agent starts dynamic workflow runs, with nobody watching.

1. **Order the start correctly.** Open `client.beta.sessions.events.stream(session.id)` first and send the `user.message` afterward.
2. **Track runs by ID.** Add a run at `workflow_run.created` and remove it at `workflow_run.status_ended`. Leave it in the set on `workflow_run.error`, which doesn't end a run.
3. **Answer allowed custom tools on arrival,** and survive a refusal. The server can reject an answer with a 400, for example after it has archived the calling thread. Here `call_tool()` is your own function, which runs the tool and returns text:

```python
if event.type == "agent.custom_tool_use" and event.evaluated_permission == "allow":
    result = call_tool(event.name, event.input)
    try:
        client.beta.sessions.events.send(
            session.id,
            events=[{
                "type": "user.custom_tool_result",
                "custom_tool_use_id": event.id,
                "content": [{"type": "text", "text": result}],
            }],
        )
    except anthropic.BadRequestError as error:
        print(f"Answer to {event.name} refused: {error.message}")
```

4. **Deny calls that ask for confirmation.** A call under `always_ask`, or under `auto` with no determination, waits indefinitely for the client. Answer every `agent.tool_use`, `agent.mcp_tool_use` and `agent.custom_tool_use` whose `evaluated_permission` is `ask`, and deny it while unattended. Approving them all would convert `always_ask` into always allow.
5. **Plan for the budget.** A run that ends while the session is paused at its budget gets no agent turn on its ending notice (the server's message to the agent that the run ended) until you raise or remove the budget.
6. **Exit on two conditions only:** a `session.status_idle` with `end_turn` while no run is open, or `session.status_terminated`. Other idles leave the loop waiting, so write handling for `budget_reached` and `retries_exhausted`.